Claude Models on Google Cloud (Anthropic managed) is the Claude API, operated by Anthropic, which you reach through your Google Cloud project. The responsibilities are split between the two companies: Anthropic runs the API itself, and Google Cloud takes care of access and billing. Google Cloud has two offerings for Claude models, and the words "Anthropic managed" in the name identify this one.